# Open questions in Brand Voice discovery

Tribe AI's Brand Voice plugin for Claude Cowork includes a skill called discover-brand, which coordinates a discovery agent that searches platforms such as Notion, Confluence and Google Drive for brand materials. The agent's output is a structured discovery report. Part of that report is a set of open questions, which arise when the agent encounters ambiguity that it cannot resolve.

The skill names three kinds of ambiguity. The first is conflicting documents, and its example is a 2023 style guide set against a 2024 brand update. The second is a missing critical section, as when no social media guidelines are found. The third is terminology that is inconsistent from one platform to another.

An open question never reaches the user bare. According to the skill, every open question includes an agent recommendation, and Claude is told to present the questions as "confirm or override" and not as dead ends. The user therefore either accepts what the agent recommends or replaces it with a different answer.

Open questions also shape what happens once the report has been presented. Among the next steps that Claude is told to offer, two differ in how they treat the questions. "Resolve open questions first" means working through the high-priority questions before guidelines are generated. "Generate guidelines now" goes straight on, chaining to the `/brand-voice:generate-guidelines` command with the discovery report as input.